Sending several analysis requests to Claude at the same moment often takes less total time than sending them one after another. An app that needs metal, polymer, ceramic and composite evaluations of a part can start all four together and then combine the answers. Faster execution of this kind is among the advantages of a parallelization workflow, the split, run in parallel and aggregate pattern.